# Translation table: from a job description to Claude Managed Agents settings

Before running a Claude Managed Agents config, read the job one clause at a time and ask what each clause demands. Here is a sample job:

*"Every night, read the release notes on two vendor sites, install our parser, query the shipping service with our API key, and write a summary."*

The environment (the sandbox configuration) uses `limited` networking.

| Clause | What it demands |
|---|---|
| "Every night" | A deployment: `deployments.create()` with `schedule` and `initial_events`. Each firing creates its own session, so no per-session kickoff is sent. |
| "read the release notes" | `web_fetch` set to `enabled: true`, and both vendor sites in the environment's `allowed_hosts`. |
| "install our parser" | `allow_package_managers: true` in the networking settings. |
| "with our API key" | An `environment_variable` credential. Code in the sandbox sees a placeholder, and the true key is swapped in at egress, as the request leaves. |
| "query the shipping service" | The service's host reachable under the networking choice. |
| "write a summary" | A definition of "done" that can be checked. |

The toolset entry for this job lists both web tools and enables only the one it needs:

```yaml
type: agent_toolset_20260401
configs: [{name: web_fetch, enabled: true}, {name: web_search, enabled: false}]
```

A job that has to find pages, not just read known URLs, would enable `web_search`.

Two checks produced no row here but belong in every pass. Each MCP server and each repo mount needs its credential, and each file, repo or dataset that the job mentions must be mounted. Any verb without an enabled tool or MCP server behind it is a gap to close before the run.